Assembling a tool call and its citable reply in Python can be done with typed constructors. For the Claude Messages API, the pair looks like this:

```python
from anthropic.types import (
    SearchResultBlockParam,
    TextBlockParam,
    ToolResultBlockParam,
    ToolUseBlockParam,
)

call = ToolUseBlockParam(
    type="tool_use",
    id="toolu_01A09q90qw90lq917835lq9",
    name="search_knowledge_base",
    input={"query": "return policy"},
)

reply = ToolResultBlockParam(
    type="tool_result",
    tool_use_id="toolu_01A09q90qw90lq917835lq9",
    content=[
        SearchResultBlockParam(
            type="search_result",
            source="https://docs.company.com/returns",
            title="Returns",
            content=[TextBlockParam(type="text", text="Unused items can be sent back.")],
            citations={"enabled": True},
        )
    ],
)
```

`call` belongs in an assistant message and `reply` in the user message that follows. The four helpers used here, `ToolUseBlockParam`, `ToolResultBlockParam`, `SearchResultBlockParam` and `TextBlockParam`, ship with the Anthropic Python SDK under `anthropic.types`.